**The name `mcp__expense__check_policy`**

`mcp__expense__check_policy` is how the Claude Agent SDK refers to the `check_policy` tool of an MCP (Model Context Protocol) server that was registered as `mcp_servers={"expense": policy_server}`. The middle part matches the registration key `expense`, and the parts are joined by double underscores. One identical string serves in two places in Python code: the `allowed_tools` list of `ClaudeAgentOptions` and the `tools` list of an `AgentDefinition` subagent.

```python
ClaudeAgentOptions(
    mcp_servers={"expense": policy_server},
    allowed_tools=["Agent", "mcp__expense__check_policy"],
)
```